# Welcome note: which Claude models our new projects start on

You will see many model names in older repositories, so here is where the Opus and Sonnet lines of the Claude API stand today.

The default model is Claude Opus 5.6, the current Opus. It is billed at $4 per million input tokens (MTok) and $20 per million output tokens, and reading from the prompt cache costs $0.20 per MTok. The current Sonnet is Claude Sonnet 5.6, at $2 input, $10 output and $0.10 for cache reads. Neither release changed the price: Opus 5.6 costs what Claude Opus 5.5 costs, and Sonnet 5.6 costs what Claude Sonnet 5.5 costs. Each has a 1M context window and a 128K output limit.

Three points tend to surprise newcomers.

1. **Effort.** The effort setting has a per-model default. Opus 5.6, Sonnet 5.6 and Opus 5.5 use `medium`. Sonnet 5.5 uses `high`, on recalibrated levels. A service that never sets effort runs one level lower after switching from Sonnet 5.5 to Sonnet 5.6.
2. **Retention.** Opus 5.6 requires 30-day data retention, unless Anthropic has authorized the organization to use it with zero data retention. Sonnet 5.6 picked up the other Opus 5.6 changes but has no retention requirement.
3. **Missing features.** Do not plan on fast mode for Opus 5.6 or Sonnet 5.6 unless the docs list it, and do not plan on 300K batch output, which neither model has. Fast mode is offered for Claude Opus 5, on the Claude API only.